**Distributing design systems without Git**

An organization that doesn't use Git can still share design systems (brand files for designs and slides) in Claude Desktop on third-party (3P), because a plugin marketplace can be a file on a web server. The standard place to serve it is the organization's inference gateway or bootstrap server. A different web server becomes an option in Claude Desktop 6.6395.0 or later, on two conditions: the marketplace's entry has `manifestSha256`, and `marketplace.json` has `sha256` for the plugin's archive.